An aquarium-supply shop's chatbot has separate staging and production workspaces. The developer attaches a ready-made AWS policy to the staging role and wonders whether it stops at the staging workspace.

It does not. AWS provides five managed IAM policies for Claude Platform on AWS, and every one applies to `Resource: "*"`. The widest is `AnthropicFullAccess`, which grants `aws-external-anthropic:*`, meaning every action under the service's IAM prefix. The remaining four differ in which actions they allow:

- `AnthropicReadOnlyAccess`
- `AnthropicInferenceAccess`
- `AnthropicLimitedAccess`
- `AnthropicSelfHostedEnvironmentAccess`

Picking a smaller managed policy trims the actions but leaves the resource scope unchanged. Keeping the staging role inside one workspace takes a custom policy whose `Resource` is that workspace's ARN:

```text
arn:aws:aws-external-anthropic:{region}:{account-id}:workspace/{workspace-id}
```

The last segment is the `wrkspc_...` ID that is also sent in the `anthropic-workspace-id` header.